A support team lead needs a short outage notice in French within minutes. Generic machine translation worries him, because his company always uses particular words for its product features and writes in a set tone.

His company works in Smartling, the cloud-based translation management platform, and the Smartling MCP server listed in the Claude plugin marketplace covers this case. According to the listing, it can translate text instantly using Smartling's MT API, where MT stands for machine translation. The translation applies the user's glossary (the approved list of terms), style guide (the rules for tone and writing) and preferred terminology. With the plugin added to Claude, he can paste the notice into the conversation and ask for the French version, and the company's own terms and style rules are applied to it.